`package_skill.py`, the packaging script of the skill-creator skill in Anthropic's anthropics/financial-services GitHub repository, validates a Claude skill automatically before it packages anything. It is run as follows:

```bash
scripts/package_skill.py <path/to/skill-folder>
```

The validation covers four areas: YAML frontmatter format and required fields; skill naming conventions and directory structure; description completeness and quality; and file organization and resource references. The frontmatter is the metadata block in a skill's SKILL.md file, where `name` and `description` are the required fields.